**Q: After the books close, does Claude always suggest doing taxes next? A colleague told me it's a standard offer.**

A: No, that offer is conditional. In Step 9 of the `month-end-prep` skill in Anthropic's Small Business plugin, Claude is told to say in one line what closed and what is still open, then make at most three next-step offers. "Cash forecast" runs `cash-flow-snapshot` on the freshly closed numbers. "Build me a report" runs `report-builder` to publish and distribute the packet. "Taxes" runs `/tax-prep` when quarter or year end is near, and it is offered only when the business context's Country is US, because that chain's tax math is US federal. An offer the owner declined is never repeated in that session.